Tomasz runs the observability stack at a logistics firm. Spans from one workspace have stopped arriving at his collector, and he wants to know from Terraform whether exports are still switched on for that endpoint.

In the Anthropic Terraform provider, which is in public beta, the answer is the `state` attribute of the `anthropic_telemetry_destination` resource, which represents an OpenTelemetry destination. `state` has two nested attributes, `enabled` and `disabled`, and they show whether the destination receives deliveries.

Because `state` is read-only, Tomasz cannot fix things by editing his configuration, and Terraform does not change it. If the API has disabled the destination, he enables it again through the Console or the API. Running `terraform apply -replace` would also produce an enabled destination, but it deletes the old one first, so export stops if the API refuses the new one.